How much a particular person in an organization used or spent is not something the Claude Console can currently report. Spending can be viewed by Workspace, model, and month, and token usage can additionally be viewed by API key, but splitting either one by individual user is not possible at present. This limit applies to both parts of cost and usage reporting, the Usage page and the Cost page.